Capping how many RBAC (role-based access control) Groups the Anthropic Terraform provider fetches takes one number. By default, the `anthropic_beta_rbac_groups` data source fetches every item, and a value of 0 also means that all items are fetched rather than none. Any limit on the count goes in the data source's only optional argument, a Number called `max_items`. The provider (`anthropics/anthropic`) is in public beta.